**How Claude Code screens git addresses for plugins**

Before it invokes git to add a plugin marketplace (a catalog of plugins), install a plugin, or perform an update, Claude Code inspects the git address. Two kinds are turned away: addresses that git might interpret as a server or folder other than the one displayed, and addresses using a protocol that Claude Code doesn't support. The failure tells you what to correct right after the address itself, so edit the address as instructed and try the command again. The message to search for is `Invalid git URL`.